A developer behind a real-estate analysis tool listed two helper agents for his lead agent. While inspecting a session, he notices work going to a helper he never created, running on the lead's own model, and suspects a bug.

This is a default of Claude Managed Agents (beta). In a `multiagent` block of type `multiagent_20261001`, the setting `subagents.inline_agents` is on unless disabled. It lets the coordinator, the agent that delegates, hand work to agents it defines itself in addition to those listed in `subagents.predefined_agents`. These inline agents run on the coordinator's model and have all of the coordinator's tools.

If that flexibility suits the property research, nothing needs changing. To keep the coordinator to the listed agents, he sets `"inline_agents": {"type": "disabled"}` inside `subagents`. The older `coordinator` type, the only one available on Amazon Bedrock, delegates only to the agents it lists.